**How long should an instruction last? Three lifetimes for mid-conversation system messages (Claude Messages API)**

A mid-conversation system message is a `role: "system"` entry placed inside `messages`, available on supported models such as `claude-opus-5-6` and `claude-opus-4-8`. It exists because of how prompt caching works. The API hashes `tools`, next `system`, and finally `messages`, and a hit demands an exact byte match with a recent prefix up to the cache breakpoint. Lengthening the top-level `system` field by a single sentence loses the cache for that field and for all cached messages after it. When planning late instructions, sort them by how long they should apply.

| Lifetime | Example | Approach |
|---|---|---|
| Rest of the session | A new persona, or "from now on, write all SQL as parameterized queries" | Append one system message; dozens of cached turns are spared reprocessing |
| While a mode is on | Standing consent to launch multiagent workflows automatically | Send a granting message, brief refreshers every several turns, and an exit notice at switch-off |
| One turn | "The user hasn't heard from you in a while" | Use a turn-scoped system message |

The last row addresses accumulation. A harness (the code that drives the agent loop) may nudge the model after every batch of tool results, and ordinary messages would stack up. A turn-scoped system message renders for one turn and costs nothing afterward, so only the latest copy reaches the model and nothing needs removing from the history.

The middle row suits expensive capabilities that an application enables for a session and later disables.

Fast-changing context that needs system-level weight, such as a session deadline or a freshness note, also belongs in a mid-conversation system message, since it varies too often to be part of the cached prefix.